A grant writer who works entirely from the keyboard is polishing a proposal in Claude Docs, where people write rich-text documents together with Claude. She selects a sentence and presses Tab again and again, hoping to land on the bar of formatting buttons, but she never gets there.

In Claude Docs, Tab from the text never reaches the formatting toolbar. She should select the text and press Cmd+F6 (Ctrl+F6 on Windows), which moves focus, meaning the place where key presses go, into the toolbar. Focus stays there after she uses a formatting button, so she can apply more than one format in a row.

The shortcut also matters for screen reader users. If the screen reader's own cursor arrives at the toolbar some other way, certain buttons, such as "Comment" and "Link," ask the user to press Cmd+F6 (Ctrl+F6 on Windows) first.